The first time Claude works in a freshly approved Slack channel, it should already have the tools that the team there needs. Setting up the channel with `enabled` as `true` (C# and Go: `Enabled`) switches Claude on, and the access comes in a separate step that should follow immediately. Claude Tag packages access in named sets called Bundles. Attach every one that the channel requires directly after setup, using the Claude Tag API, which is in beta and offered only to Claude Enterprise organizations.